Auto-review in Claude Science works on a computer, either at claude.ai or in the Claude desktop app. The feature has Claude check its work when it finishes an analysis in which it ran code. It doesn't run in Cowork or in scheduled tasks, and some chats don't support it. If a review doesn't start, the user can select **Review** in the chat's activity panel or ask Claude to check its work.